The Snowflake MCP server, which retrieves structured and unstructured data from a Snowflake account, includes support for Cortex Agents. Its entry in the Claude marketplace on claude.com ties a specific claim to this support, stating that with it the server "empowers teams to unlock deep insights from their data." Cortex Agents also appears among the tools that the entry names.